audit-xls, a spreadsheet-auditing skill in the earnings-reviewer agent plugin of Anthropic's anthropics/financial-services repository, gives balance sheet balance first priority when Claude audits a financial model. Its note is headed "BS balance first", where BS stands for balance sheet. The reason given is that if the balance sheet doesn't balance, "everything downstream is suspect".